When an Anthropic organization on Claude Models on Google Cloud (Anthropic managed) has several workspaces, each file, skill, batch or Claude Managed Agents session belongs to a particular one of them. The same holds for other workspace resources. The request itself determines which workspace is the owner. You make that choice through the value you set for the request, the workspace ID, which is different for each workspace.